`terraform apply` with the Anthropic provider (beta) can't, in one run, both create a workspace and manage Managed Agents resources inside it. The provider signs in before it plans, and the credential decides the workspace. The work is split into two configurations. The second runs with a credential for the new workspace and sets `workspace_id` in its provider block, so the provider stops if the credential acts anywhere else.